**`mcp_oauth` and `static_bearer` credentials**

`mcp_oauth` and `static_bearer` are the two credential categories in a Claude Managed Agents vault (its store of third-party credentials) that are keyed by `mcp_server_url`. A `static_bearer` credential holds a fixed `token`. An `mcp_oauth` credential holds an `access_token`, an `expires_at` value and an optional `refresh` block, which Anthropic uses to refresh automatically. The `token_endpoint_auth.type` for that refresh is one of `none`, `client_secret_basic` or `client_secret_post`.